**Pull request comments: "tidy up the hill-climb output folder"**

The pull request under review reorganized a working directory that `/claude-api hillclimb` (an iterative run-change-rerun loop against a fixed eval of a Claude-powered app) had created from scratch in the default layout. It made four edits.

**Edit 1: move `.claude/hillclimb/search-agent/` to `tools/evals/search-agent/`.** Accepted. `.claude/hillclimb/<flow-name>/` is just a reasonable default path, and the directory may live wherever suits the repository.

**Edit 2: rename `results.jsonl` to `scores.jsonl`.** Rejected. The report generator reads this tree directly, which makes every file name and field name in it an exact contract. `results.jsonl` keeps its name and its shape of one JSON object for each combination of case and rep, where a rep is one repeated run of a case.

**Edit 3: keep `summary.json` only in `baseline/`.** Rejected. `summary.json` is the header for one variant, so `v1/`, `v2/` and each later round folder carry their own, next to their own `results.jsonl`.

**Edit 4: add a script that writes `trajectory/scores.tsv`.** Unnecessary. The report builder derives that file in both its full and lite versions. It records each case's mean on the primary metric, with a column for every round.

**Author's objection:** "Another team's hill-climb uses entirely different file names."

That team had a results directory and layout from an earlier eval, and in that situation the existing layout is retained. The default tree applies only to a fresh start. Both teams owe the same data from every run: for each case, the full transcript, `model`, `usage` and the grade dict, all captured from one and the same model call.